Which ticket comes first? A project coordinator at a podcast-transcript editing service has two cards on her board, "talk to Anthropic" and "agree to the terms", and wants to offer Anthropic's safeguards to studios that use the service. Its traffic runs on Claude Platform on AWS.

The program is Enterprise Frontier Safeguards (EFS). On Claude Platform on AWS and Claude Models on Google Cloud (Anthropic managed), setup opens with two ordered steps:

1. **Accept the terms.** An admin goes to the Claude Console's Grants or Programs page, clicks **Open Verification Portal**, and follows the acceptance instructions for the platform.
2. **Contact the account team.** The company asks its Anthropic account team for the remaining setup steps.

The terms card goes on top. Work on the remaining steps begins only after the team confirms that the organization can offer EFS to customers.